An operations engineer at a survey firm has a tool that edits outbound calling campaigns, and now a manager asks for a control that changes only a campaign's status. Rather than folding that into the general edit request, the engineer can use a separate operation. The Zoom Contact Center API, as inventoried in the partner-built Zoom plugin for Claude, lists a dedicated endpoint for updating an outbound campaign's status:

```
PATCH /contact_center/outbound_campaign/campaigns/{campaignId}/status
```

Its operation ID is `Updateanoutboundcampaignstatus`. It uses the same PATCH method as the general campaign update (`updateOutboundCampaign`, on the path without `/status`), so the trailing `/status` segment is what tells the two apart. Scopes are defined per operation, so the engineer should check Zoom's API Hub page for this operation before building.